**Worked example: a first call to Claude from a k3s pod**

An engineer has a pod named `inference-worker` on a self-managed k3s cluster and wants it to call `claude-opus-5-6`. Workload Identity Federation (WIF) lets the pod exchange a token signed by the cluster for an Anthropic access token. The cluster-signed token is a projected service account token, a JWT that Kubernetes writes into a mounted volume and rotates before it expires.

She mounts that volume at `/var/run/secrets/anthropic.com` with the file name `token`, then gives the container five environment variables:

```yaml
env:
  - name: ANTHROPIC_IDENTITY_TOKEN_FILE
    value: /var/run/secrets/anthropic.com/token
  - name: ANTHROPIC_FEDERATION_RULE_ID
    value: fdrl_...
  - name: ANTHROPIC_ORGANIZATION_ID
    value: 00000000-0000-0000-0000-000000000000
  - name: ANTHROPIC_SERVICE_ACCOUNT_ID
    value: svac_...
  - name: ANTHROPIC_WORKSPACE_ID  # required when the rule covers multiple workspaces
    value: wrkspc_...
```

The first variable points at the projected token. The other four identify the federation rule, the organization, the Anthropic service account and the workspace.

Her Python program repeats none of these values. The Anthropic Python SDK picks them up from the pod's environment, so the constructor is empty:

```python
import anthropic

client = anthropic.Anthropic()

message = client.messages.create(
    model="claude-opus-5-6",
    max_tokens=1024,
    messages=[{"role": "user", "content": "Hello, Claude"}],
)
print(next(block.text for block in message.content if block.type == "text"))
```

The final line prints the first text block of the reply.

She also writes no refresh loop. Each time the SDK performs an exchange, it opens the token file on disk again, and it renews the Anthropic access token automatically. The file that Kubernetes rotates is the same file that the SDK rereads.